Code review at a genealogy startup turns up a gap: the code that drives the browser through parish-record archives trusts every number it receives, on the assumption that bad values get rejected upstream.

They don't. With the browser use tool (`browser_toolset_20260801`), the Claude API states the input bounds to the model, for example `claude-opus-5`, but doesn't enforce them. The executor, which is the application code that runs each call, should validate these:

| Input | Member | Range | Default |
| --- | --- | --- | --- |
| `scroll_amount` | `scroll` | 1 to 10 notches | 3 |
| `repeat` | `key` | 1 to 100 | 1 |
| `duration` | `hold_key`, `wait` | 0 to 30 seconds | not optional |
| `depth` | `read_page` | minimum 1 | 15 |

Coordinates need the same care: the executor checks them against its viewport. The tool runs entirely in the startup's own browser environment.